`RateLimitError` and `APIStatusError` mark the two retryable branches of the Anthropic Python SDK's error-handling pattern for the Claude API. For the rate limit, the wait in seconds is read from the `retry-after` response header, and 60 seconds applies when the header is missing. For the status error, the retry-later case is a `status_code` of 500 or higher, which signals a server error.

```python
try:
    response = client.messages.create(...)
except anthropic.RateLimitError as e:
    wait = int(e.response.headers.get("retry-after", "60"))
    print(f"Try again in {wait}s")
except anthropic.APIStatusError as e:
    if e.status_code >= 500:
        print("Server error, retry later")
```